A quarterly estimated payment, or a year-end 1099-NEC list with an accountant packet, is the end product of a two-link chain in Anthropic's small-business plugin. Those materials come from the tax-season-organizer skill, which receives its figures only after the month-end-prep skill has confirmed that the books are closed and reconciled. The skill that joins the two links in that order is tax-prep, found in the GitHub repository anthropics/knowledge-work-plugins.